**Briefing: when a non-lawyer is about to receive a no**

Some triages in the ai-governance-legal plugin (anthropics/claude-for-legal on GitHub) end in NOT APPROVED. Where the practice profile, the plugin's CLAUDE.md file, gives the Role as Non-lawyer under `## Who's using this`, the `use-case-triage` skill has Claude pause before issuing a rejection that cuts off a proposed use case. Claude is to ask whether an attorney has reviewed it, and only an explicit yes lets the result go out.

The pause mirrors the one placed before approvals. According to the skill, a wrong rejection is a consequential error too, the business will push back regardless of the call, and a hard no from a non-lawyer without an attorney in the loop fails in the same way as a hard yes.

A user who has not yet seen an attorney gets a 1-page brief to take to one. It sets out the use case and its scope, the specific red line or registry entry that blocks it, and what a narrower version that might clear the elevated governance tier could look like, if one exists. It also anticipates what the business will likely ask the attorney for and lists three questions to put to the attorney before accepting the no.

Anyone without an attorney is pointed to the professional regulator's referral service as the fastest starting point: the state bar in the US, the SRA or Bar Standards Board in England & Wales, the Law Society in Scotland, NI, Ireland, Canada or Australia, or the local equivalent.

The final NOT APPROVED output states its reason as a specific red line, policy prohibition or registry entry. It may add a workable narrower version only when that is genuinely true.